**Having Claude Tag act as an account an admin signed in to**

When Claude should work in a service as a particular signed-in account, a Claude Tag admin performs the sign-in one time and the agent acts as that account afterward. The available targets are limited to a fixed set of providers and any remote MCP connectors already added by the organization on claude.ai, and the latter may rely on fixed headers rather than signing in. An OAuth API outside those two groups can't be connected this way. In the custom connector form, this credential type is called **MCP Connector**.